**The "refusing to plan or apply" error in Terraform for the Claude API**

Credentials from the wrong organization make the Anthropic Terraform provider halt before it plans or applies anything:

```text
the configured credentials belong to organization 11111111-..., but the
provider is pinned to organization_id = 00000000-...; refusing to plan or
apply. Use credentials for that organization or update organization_id
```

The check compares the credentials with `organization_id`, an argument that is mandatory in each provider block on the Claude API, while the cloud platforms take different arguments. To get the right ID, run `ant auth status` or open Organization settings in the Claude Console.